A procurement analyst, Wei, fills in the same vendor form for every software purchase, and Claude Enterprise is next. The form has blanks for certifications held and for independent security testing. He has started drafting an email asking a sales contact to dig up the paperwork.

The Anthropic Trust Center is the place to look first. It is Anthropic's security and compliance overview, and it provides three kinds of material: certifications, pen test reports, and compliance documentation. The certifications are SOC 2 Type II and CSA STAR. A pen test, short for penetration test, is an authorized attempt to break into a system in order to find weaknesses.

Wei can fill the certification blanks with SOC 2 Type II and CSA STAR and use the pen test reports for the testing question. The Enterprise Plan Overview is a second place to review security details.